**Q: I recall Claude Code 2.1.142 being the release that moved fast mode off Opus 4.6. Is that right, and did anything change for plugins or hooks?**

A: That's right. Claude Code 2.1.142 made Opus 4.7 the default for fast mode, replacing Opus 4.6. It offered this setting to pin fast mode to Opus 4.6:

```bash
CLAUDE_CODE_OPUS_4_6_FAST_MODE_OVERRIDE=1
```

On the plugin side, a plugin with a root-level `SKILL.md` and no `skills/` subdirectory began to be surfaced as a skill. For hooks, configuring a prompt- or agent-type hook for `SessionStart`, `Setup` or `SubagentStart` began showing a clear "use a command-type hook instead" error.